**Can I trust the "interrupted" marker in a session's history? A file write and an MCP call both show it after my pause (self-hosted Claude Managed Agents), and I'd like to skip verifying them.**

Verify both, since the marker doesn't show that nothing happened. While the agent's status is still `pausing`, any worker can start a queued command or file write, including one that the history lists as interrupted. MCP calls and custom tool calls that were already sent can run to completion too.

The check differs by kind. For the file write, or any command, stop the sandbox and look at whether the last tool calls took effect. For the MCP call, or a custom tool call, stop your application and read the tool's own records.